Kwame manages messaging for a gym franchise and wants to tidy up. He plans to add a sending identity for a new location and remove an old one that looks unused.

Both actions carry consequences, according to the listing for the Sent connector for Claude, which manages customer messages on SMS, WhatsApp and RCS. A Sender Profile is the kind of profile Kwame has in mind. The listing warns that creating a Sender Profile can claim a phone number and incur registration fees. It also warns that deleting a Sender Profile can disconnect WhatsApp and release its numbers. For Kwame, the new location's profile may cost money, and removing the old profile may cut off a WhatsApp connection and give up its numbers. The connector can view a profile and check its channel readiness, which he can do before deleting.